**I'm new to SOX and keep hearing that things like our code of conduct count as "controls." Would Anthropic's audit-support skill really treat a code of conduct as one?**

Yes. The audit-support skill in Anthropic's finance plugin lists "Tone at the top / code of conduct" as its first example of an entity-level control, meaning a broad control that works at the organizational level and touches multiple processes. Other examples on the same list are the risk assessment process, the audit committee's oversight of financial reporting, and the internal audit function along with its activities. None of these belongs to one transaction cycle, which is what sets them apart from a control like a three-way match of purchase order, receipt and invoice. The skill says qualified financial professionals should review any testing workpapers and assessments.